**Q: I'm new to this and my vendor invoices are scattered all over my inbox. What does Anthropic's ap-processor skill do if I have no dedicated place for bills?**

It offers to set one up. When a business owner has no AP label (a mail label for accounts-payable messages), the ap-processor skill in Anthropic's Small Business plugin tells Claude to offer to create one and to give the owner a forwarding address to use with vendors. This is a one-time setup. According to the skill, that single change "removes most of the manual work permanently." A mail AP label or folder, in Gmail or Microsoft 365, also sits at the top of the skill's ranking of how cleanly bill data arrives.